**Asking for input without storing a session in MCP**

An MCP server can ask a client for additional information and remember nothing between the question and the answer. The 2026-07-28 specification makes this possible by having the context travel with the messages: the server packs it into its response, and the client returns it on the second attempt. Because each request stands alone, the retry is handled purely from its own contents, with no shared storage layer or stateful load balancing. The pattern is called Multi Round-Trip Requests (MRTR), and the field that carries the context is `requestState`.